A `400` from a Claude Tag API request that changes a guest policy can mean that the chosen value isn't available to the organization. One value carries that condition. It's the option that keeps Claude answering while a Slack guest is in the channel but limits it to the Bundles attached directly to that channel. In `guest_policy` it is written `{"type": "channel_only"}`, and claude.ai displays it as **Channel only**. The Claude Tag API is in beta, and only Claude Enterprise organizations have access to it.